**Worked example: starting a Claude API app in Claude Code 2.1.69**

Marta, a developer who prefers to dictate in Polish, is starting an application that calls the Claude API. She runs `claude --version` and sees 2.1.69, the release of March 5, 2026. Three changes in that version shape her session.

**Speaking the request.** Polish was among the ten languages that voice speech-to-text gained in 2.1.69, raising the total to 20. The other nine were Russian, Turkish, Dutch, Ukrainian, Greek, Czech, Danish, Swedish and Norwegian. Marta can therefore describe the application aloud in her own language.

**Picking the skill.** Her project is built on the Claude API and the Anthropic SDK, which is the purpose of a skill added in the same release. She invokes it:

```
/claude-api
```

**Fetching the specification.** The requirements are in a PDF that a tool on one of her MCP servers returns. MCP servers supply external tools to Claude Code. In earlier versions, such a result was dumped into the conversation context as raw base64. Version 2.1.69 changed this: the decoded bytes are saved to disk with the correct file extension, so Marta ends up with a PDF file. The same handling covers tools that return Office documents or audio.

**Following a link.** The specification links to a binary file on the web, and Claude retrieves it with the WebFetch tool. Since that release also made WebFetch save binary responses alongside its summary, Marta gets both the summary and the saved file.